**Reference table: values that drift between requests**

Preserved thinking on the Claude API binds each `thinking` block to the top-level `system` prompt, the set of `tools` and every earlier message. It applies to Claude Fable 5.2, Claude Mythos 5.2, Claude Fable 5.1, Claude Mythos 5.1, Opus 5.5+, Sonnet 5.5+ and Claude Haiku 5.5. A value that is recomputed between requests can change one of those parts, and the reasoning after the change is then dropped (`drop_block`) or the request fails (`error`).

| Part of the request | What to look for |
|---|---|
| `system` or the first user message | Date or time, working directory, git status, an account or user line, memory or instruction files re-read from disk, feature flags, model or client version strings, a token or turn counter |
| Membership of `tools` | A list derived from live state: connected MCP servers, plugins, permissions, a feature flag |
| Tool descriptions and schemas | Anything dynamic rendered into them |
| Tool names written in the system prompt | A list of callable tools served by one generic dispatcher tool |

The order of tools in the array is not a concern, since they are compared as a name-keyed set.

The last row is easy to misfile. When the prompt names the tools and a single dispatcher executes them, adding or removing one edits the system prompt rather than `tools`. The remedy is to leave the prompt fixed and announce each change in an appended message, for example "You can now call X". Instructions for a mode such as plan or read-only take the same appended form.

Drift also has triggers that ordinary back-to-back turns never exercise. Check whether a restart, a resume, a deploy or a new template version re-renders the system prompt or the opening message of a conversation already in progress.